**Q: I only have Slack's own IDs for a channel. How can I check whether it's been set up for Claude Tag?**

Use the List Slack Channels endpoint of the Claude API beta, GET `/v1/organizations/claude_tag/slack_channels`, which normally lists the set-up channels of one Slack workspace, and pass `slack_channel_id` as well. The request then looks up that single channel by its Slack identifiers. If the channel is set up, `data` holds it, and if it is not, `data` is empty. The paging parameters `limit` and `page` are ignored in this kind of lookup, so there is no reason to send them.